Tool calls can stall on self-hosted Claude Managed Agents even while the Docker Compose stack's sandbox workers are running. Creating a session is enough to occupy capacity, and a session that nobody messages can keep its place for as long as an hour. Ten such sessions can therefore make an eleventh session's tool calls wait. The limit comes from the worker count: the stack launches 10 workers, with one session's container per worker at any moment.